**Why doesn't the row's `ending_at` match the end time I asked for?**

*I requested Claude cost data ending at 14:45 UTC, but the row says 14:00. And what end time do I get if I leave it out?*

Without a time bucket, the Claude API's beta Get Cost By Dimension endpoint (`GET /v1/organizations/analytics/cost`) covers whole hours, so your requested `ending_at` is rounded down to the hour: 14:45 becomes 14:00. If you omit `ending_at`, the endpoint takes the earlier of now and `starting_at` plus 31 days, then rounds that down to the hour.

When `time_bucket_width` is set, each row's `ending_at` is instead the end of that row's time bucket. In both cases the value is an RFC 3339 UTC timestamp and is exclusive, so the row covers usage up to but not including that moment.